Marta builds a command-line tool with Claude Code and acts as its tester. She runs each change herself, copies the error back, waits for a fix and runs it again.

The Claude Code team's number one tip addresses this loop: verification, which means giving Claude a way to check its own work. Doing so markedly improves the quality of the final result, because once Claude can close the feedback loop on its own, it iterates until the output is right.

Verification looks different in each domain. It may be bash commands, test suites, simulators or browser testing, and the team advises investing in the kind that fits your domain. For Marta's tool, that means bash commands and a test suite. She can prompt: "Make the change, run the tests and the command, and keep fixing until they pass."